A technical writer is putting together an internal catalog of the tools her company defined itself for its support agent. The agent is a Managed Agents agent on Amazon Bedrock, and she asks what details Terraform can pull for each homegrown tool.

The answer is in the `anthropic_beta_bedrock_agent` data source of the Anthropic Terraform provider, a provider in public beta. Its nested schema `tools.custom` describes a custom tool with four read-only attributes:

- `name` (String)
- `description` (String)
- `input_schema` (String), the JSON Schema for the tool's input parameters
- `permission_policy` (Attributes), the permission policy for this tool

To reach them, the configuration gives the data source the agent's `agent_id` and reads the `tools` list. Her catalog can carry one column per attribute. The `permission_policy` cell may come back empty, because the policy can be absent when none was set, and that means `always_allow`.